An investment banking associate named Olu wants help sorting deal emails and tries to add Claude to Outlook himself. He has confirmed that the listing page is signed in with his work Microsoft account, yet selecting "Get it now" never completes the install.

His organization may restrict who can install Outlook add-ins. In Exchange Online, a user role called My Marketplace Apps controls whether people can install add-ins from the store for themselves. Microsoft enables that role for everyone by default, but an organization can remove it.

Olu asks his Microsoft 365 administrator for one of two things. The administrator can assign him the My Marketplace Apps role so that he can install Claude for Outlook himself. Alternatively, the administrator can deploy Claude for Outlook to the organization through the Microsoft 365 Admin Center, under Settings, then Integrated apps.